**How to Sign In to the Atlan Plugin and Send First Requests**

These steps cover connecting Claude Code to an Atlan data catalog with the Atlan plugin and starting to use it.

**Step 1: Install the plugin.** Authentication comes after installation, so the Atlan plugin must be in place first.

**Step 2: Authenticate.** In Claude Code, run:

```
/mcp
```

This command opens a browser-based login flow. No API key has to be created or pasted, because the plugin runs on the Atlan MCP server and authenticates with OAuth 2.1.

**Step 3: Ask in natural language.** Once the login is complete, requests to the catalog are ordinary sentences. The plugin's marketplace listing offers six sample prompts. Three of them retrieve information:

- "Search for all tables related to customer revenue"
- "Show me the upstream lineage for the orders_fact table"
- "List all data products in the Finance domain"

The remaining three create or change something in the catalog:

- "Create a glossary term called 'Monthly Active Users' with a definition"
- "Set the certification status of the payments table to VERIFIED"
- "Create a data quality rule to check for null values in the email column"

The names in these prompts, such as `orders_fact`, the payments table and the Finance domain, are examples. A user substitutes the tables, columns, terms and domains found in their own Atlan catalog.